**I'm new to the C# Anthropic.Bedrock package. Which release do I need for computer use and browser use tools, and had Files and Skills gone GA by then?**

One release answers both parts. Version 0.12.0 of the Anthropic C# SDK's Anthropic.Bedrock package, dated 2026-08-19, added the computer use and browser use toolsets. The same release marked the Files API and the Skills API as GA, which stands for generally available. So 0.12.0 is the minimum to look for if you want those two toolsets, and it is also the version at which Files and Skills were reported as GA. The previous release, 0.11.0 (2026-07-16), predates both changes.